**Q: I assumed the "In this file" auto-open switch in Claude for M365 was a personal preference. A colleague says my change affected her too. Is that possible?**

Yes. **In this file** sets whether the Claude task pane opens automatically with a document, and its value is stored in the file itself. It applies to anyone who opens that file with an add-in that has the same add-in ID. Add-ins with different IDs each keep their own value, so a colleague using one with another ID would not be affected.

Claude for M365 writes the value and shows the switch in every install, even where Office does not support automatic opening. In a file that is open read-only, the add-in hides **In this file** and leaves the setting unchanged.